Five named patterns came out of system prompts in Anthropic's support-desk prompt audit, reported August 8, 2026: "verify twice", "be maximally thorough", a retired thinking setting, contradictory rules, and a hand-rolled scratchpad. All five are common in prompts written for Claude Opus 4.8 and Claude Sonnet 4.6. On Claude Opus 5 their removal had two kinds of effect. Dropping "verify twice" lowered the cost per ticket by a third, and dropping "be maximally thorough" lowered it by almost as much. Each of the remaining three, once removed, restored 7 to 11 points of accuracy.